A tabletop game studio runs a rules assistant that resends its growing conversation to the Claude Messages API on every turn. The developer assumed repeated text would be discounted without any setup.

The feature that does this is prompt caching, which resumes from a stored prompt prefix, and in the Messages API it is opt-in. A request enables it with `cache_control` in one of two places. At the top level, automatic caching applies the breakpoint, the marker ending the cached prefix, to the last cacheable block and moves it forward as the conversation grows. On individual content blocks, explicit breakpoints give fine-grained control. A multi-turn assistant suits the top-level form, shown here in the Python SDK:

```python
client = anthropic.Anthropic()

response = client.messages.create(
    model="claude-opus-5-6",
    max_tokens=1024,
    cache_control={"type": "ephemeral"},
    system="You answer questions about board game rules.",
    messages=[{"role": "user", "content": "How does trading work?"}],
)
```